Imagine a `view` command arrives for `primes.py`, but your application finds nothing at that path. The same situation arises when the command is an edit to a nonexistent file. In either case, an application implementing the Claude API's text editor tool (`str_replace_based_edit_tool`) sends back a tool result that carries the call's ID, is flagged with `"is_error": true`, and uses wording such as "Error: File not found".

```json
{
  "role": "user",
  "content": [
    {
      "type": "tool_result",
      "tool_use_id": "toolu_01A09q90qw90lq917835lq9",
      "content": "Error: File not found",
      "is_error": true
    }
  ]
}
```